Section 10.1.1.2, Consent Procedures and Documentation, of the NIH/FDA clinical protocol template in the anthropics/healthcare clinical-trial-protocol skill asks how informed consent will be administered. The protocol is to describe any proposed waivers or alterations to informed consent, any special circumstances in obtaining it, plans for obtaining consent from speakers of languages other than English, and procedures for surrogate consent for those unable to consent on their own behalf.